Research, the Claude feature that investigates across connected tools and online sources, has more context to work with when multiple integrations are connected. With those integrations in place, Claude can cross-reference internal knowledge with external market data. This is useful for competitive benchmarking, where a marketer compares their own campaign performance with industry figures.